An invoice-sorting bot logs in to the Claude API successfully at startup, then gets refused when it refreshes its access. Its developer wrapped the login in a retry loop that sends the same identity token again, and every retry fails too.

This pattern points to a replayed assertion in Workload Identity Federation. The assertion is the JWT from your identity provider that the workload sends to `POST /v1/oauth/token`. When that JWT carries a `jti` claim, it can be exchanged only once. A second exchange of the same JWT is denied, whether it comes from a retry loop or from a refresh that rereads a token that has not rotated.

The response says only `Authentication failed`, but the authentication history page in the Claude Console lists these attempts with the reason `jti_reused`. Fix the bot by minting a fresh assertion for each exchange, including each retry.